**From three minutes to seconds for passed pull request checks**

Up to three minutes could once go by before Claude learned that a GitHub pull request's checks had passed. That delay dropped to a matter of seconds in most cases on January 5, 2027, with Claude Code 2.1.359. The improvement belonged to cloud sessions that are watching a pull request, a feature of Claude Code on the web.